An in-house patent attorney at a valve manufacturer usually checks her own company's products against other people's patents. This time a competitor's valve looks as if it uses her company's patented mechanism, and she wonders whether the method changes. The patent mode of the infringement-triage skill, in the ip-legal plugin of anthropics/claude-for-legal, routes to the plugin's freedom-to-operate (FTO) skill for the detailed framework:

```
/ip-legal:fto-triage
```

Patent mode is the mirror image of that skill. It uses the same claim charts, the same doctrine-of-equivalents flag and the same all-elements rule, applied to an accused product instead of one's own. Before that workflow starts, the skill has Claude check the patent number for a `D`, `RE` or `PP` prefix, which sends the triage down a different branch. The output is a flag list for her review and makes no finding.